A public library's reading adviser needs different treatment for different parts of Claude's reply: reasoning in one style, the recommendation in another, and a catalog lookup handled separately. A feed of plain words gives the developer no way to tell these apart.

A streamed Claude response can hold text, thinking blocks and tool use. With the Anthropic Python SDK, code that handles each kind loops with `for event in stream:` inside a `client.messages.stream(...)` block and branches on `event.type`.

```python
with client.messages.stream(
    model="claude-opus-5-6",
    max_tokens=64000,
    thinking={"type": "adaptive", "display": "summarized"},
    messages=[{"role": "user", "content": "Suggest a novel for a history fan"}]
) as stream:
    for event in stream:
        if event.type == "content_block_start":
            print("\nNew block:", event.content_block.type)
        elif event.type == "content_block_delta":
            if event.delta.type == "text_delta":
                print(event.delta.text, end="", flush=True)
```

A `"content_block_start"` event announces a new block and its kind. The `"content_block_delta"` events carry that block's content.